# Runbook: the nightly deployment runs, but its web research is empty

**Applies to:** Claude Managed Agents (beta), cloud environments with `limited` networking.

**Symptom.** A scheduled deployment starts its session without error, yet `web_search` or `web_fetch` returns nothing from a site the agent needs.

**Background.** Two lists govern the web tools here: the environment's `allowed_hosts` and each tool's `allowed_domains`. A successful start does not prove that they agree.

**Check 1: an entry outside the environment.** When an enabled web tool has an `allowed_domains` entry that `allowed_hosts` does not cover, creating a session directly fails with a 400 error, as does a session update that adds the entry. Deployment-started sessions, whether scheduled or run manually, are created regardless, and the tool yields nothing from the uncovered hosts.

**Check 2: an empty or short host list.** With no entries in `allowed_hosts`, neither tool produces a page or result. A tool without its own list is held to the hosts in `allowed_hosts`; give it `allowed_domains` too.

**Check 3: a wildcard without the bare domain.** In `allowed_hosts`, `*.example.com` covers every subdomain but not `example.com`. If the tool lists `example.com`, the creation check treats it as inside the wildcard, so even a directly created session succeeds, while `example.com` itself stays unreachable.

**Check 4: a bare domain without subdomains.** The tool entry `example.com` includes all subdomains, but the same string in `allowed_hosts` excludes `www.example.com`.

**Fix.** Prefer exact hosts. List both forms only when the agent needs the site and every subdomain, as in this Python SDK call:

```python
environment = client.beta.environments.create(
    name="nightly-research",
    config={
        "type": "cloud",
        "networking": {
            "type": "limited",
            "allowed_hosts": ["example.com", "*.example.com"],
        },
    },
)
```

Each added host becomes reachable by sandbox code as well.